`context_window.current_usage` is the per-category token breakdown in Claude Code's status line JSON. It has four fields: `input_tokens` for input tokens in the current context, `output_tokens` for output tokens generated, `cache_creation_input_tokens` for tokens written to cache, and `cache_read_input_tokens` for tokens read from cache. Choose it over the combined totals (`total_input_tokens` and `total_output_tokens`) when cache hits must be kept apart from fresh input. The object can be `null` or all zeros, so scripts need a fallback.

```json
"current_usage": {
  "input_tokens": 8500,
  "output_tokens": 1200,
  "cache_creation_input_tokens": 5000,
  "cache_read_input_tokens": 2000
}
```